Skiers asking a resort's kiosk whether the north lift is open stand in the cold while the assistant works. The agent, built on the Claude API, announces its plan, checks lift status, wind and queue length in separate steps, and closes with a long recap. The developer has been adding "be brief" to the prompt in several places.

Lowering the effort parameter addresses these symptoms directly. Effort sets the tradeoff between thoroughness and token efficiency, and it is passed as `output_config: {effort: ...}`. At a lower value, expect four changes from Claude: fewer tool calls, calls that are more consolidated, less preamble, and terser confirmations. The price is some thoroughness. If the kiosk currently runs at `max`, a sensible step down is `medium`, which is often a favorable balance:

```
output_config: {effort: "medium"}
```